**Q: Slurm user here. `sacct` says `TIMEOUT` on one Binder Gauntlet step and `OUT_OF_MEMORY` on another. How should I size these?**

According to the Binder Gauntlet cluster troubleshooting table (anthropics/life-sciences), those endings likely mean that `--time` or `--mem` in the batch script is too small for the batch of candidates. Its advice is to time one small batch first and size the job from that, and to split the batch.

The guide's command for a job's status and the reason for a failure is:

```
sacct -j <id> --format=State,Elapsed,MaxRSS
```

It also reminds you to check the time format that your site expects.